**Is programmatic provisioning really required?**

That question decides how a Ruby project should create its Claude Managed Agents agents and environments. If the answer is no, the project writes the definitions into files, commits them to version control and lets `ant apply` sync them, which is the recommended route. If a program has to do the provisioning itself, the Ruby SDK offers `client.beta.agents.create` for agents and `client.beta.environments.create` for environments. Production code runs such creation during setup, away from request handling.